Each object that a Python program gets from its own Model Context Protocol (MCP) client has a matching converter in the Anthropic SDK (`mcp` extra, Python 3.10 or later). A resource becomes a file object for upload through `mcp_resource_to_file(resource)` or a content block through `mcp_resource_to_content(resource)`. A tool goes through `async_mcp_tool(tool, mcp_client)` on its way to `client.beta.messages.tool_runner()`. A prompt message goes through `mcp_message(message)`:

```python
from anthropic.lib.tools.mcp import mcp_message

prompt = await mcp_client.get_prompt(name="my-prompt")
messages = [mcp_message(message) for message in prompt.messages]
```

All four live in the module `anthropic.lib.tools.mcp`.